**Will in-flight advice still arrive after I stop the session?**

*My thinking: the advisor is spawned by the platform, so it should finish on its own. I want to halt my Claude Managed Agents (beta) session now and pick up the advice on the next turn.*

No advice will be waiting. A session-level `user.interrupt`, meaning one without `session_thread_id`, makes no exception for a running consultation. The whole session halts as usual, every thread including the primary, and the `anthropic.advisor` thread is terminated with nothing delivered.

If you need the advice, let it arrive first. It reaches the primary thread as an `agent.thread_message_received` event with `from_agent_name` set to `anthropic.advisor`. Watch for that event itself, because delivery isn't guaranteed to precede the advisor thread's idle or terminated events.